For a week, a backend developer named Lucía has run `aws` and `vault` commands herself and pasted the output into Claude Code, because both tools claim she has no credentials whenever Claude runs them.

The cause is Bash sandboxing, which runs Claude's shell commands in a sandbox and hides these tools' saved credentials by default. To expose them, Lucía adds the tool's location, such as `~/.aws`, to the sandbox's `filesystem.allowRead` list in her user settings. The entry isn't tied to one program: any sandboxed command can then read that location.

Her company may have taken that choice out of her hands. If the organization restricts `allowRead` to managed settings, which an admin edits, she has to ask her administrator. AWS profiles that assume a role or use SSO need additional `filesystem.allowWrite` entries, and `gcloud` and `az` call for `excludedCommands` instead.